When a solicitation asks how a bidder will maintain service in occupied facilities, the response needs to address noise, hours, access, disruption and the safety of building users. Three pages of general maintenance methodology read fine and score badly, since they answer an adjacent question. Going back to the requirement once the draft is done and testing the text against it literally, one phrase at a time, catches the miss. Anthropic's small-business plugin identifies this, in its grant-rfp-writer skill, as the most common scoring failure.